**I've built up project instructions and memory notes with Claude Code in the terminal. If I open the same repo in Claude Desktop, does Claude start from nothing?**

It doesn't. The Claude Code CLI and the Code tab in Claude Desktop share configuration and project memory through CLAUDE.md files. Your auto memory notes are also available in both by default, provided you work in the same repository or folder on your computer.

Windows has one exception to watch for. Notes from a WSL session usually stay separate from notes saved outside WSL, so a note made while working inside WSL may not appear in a session that runs outside it, and the reverse holds too.